**We want to compare mobile and desktop engagement using view events from the Compliance API. Will those numbers line up fairly?**

They won't. Counts of `claude_*_viewed` activities in the Activity Feed, such as `claude_chat_viewed` or `claude_project_viewed`, vary by platform because of how the apps behave. The Claude web, desktop, and mobile apps load content at different moments, sometimes in the background. They can also display a cached copy without loading it, and these activities are recorded only on a load from Anthropic's servers. A gap between two platforms may therefore reflect loading behavior alone. The counts do not correspond to messages sent or to screens viewed.